**Do we have to close Claude Enterprise completely?**

*Most of our company is moving to Claude Desktop on a cloud provider, but our executives work from their phones, and one team uses an access program our provider doesn't support yet. Is the migration all or nothing?*

It isn't. Some work may have to stay on Claude Enterprise, and both of your cases are examples. Claude Desktop on 3P (the desktop app on a third-party provider) has no mobile app and no claude.ai web app, so people who need the Claude mobile apps can't be served by it. The same goes for work under an access program your cloud provider doesn't support yet.

Keep Claude Enterprise seats for those users, and reduce the size of the organization instead of closing it.